**Q: We run the Claude apps gateway backed by Postgres. When the database fails over for a moment, can we keep the readiness check from dropping?**

Claude Code 2.1.282 added an option to the Claude apps gateway for that situation: `store.readiness_grace_seconds`. With it, the gateway's `/readyz` readiness endpoint can stay ready through a short Postgres outage. A database failover is the example that the 2.1.282 changelog gives of such an outage. The changelog describes the option for short outages specifically, so treat it as a grace period for a brief interruption like yours.